Including tools on a request for a conversation summary does not lead to a tool being run. The definitions are read and nothing more. The model that writes the summary is the one named in the request, working with the request's own system prompt, tools and thinking settings. This is how the summarization call behaves in the Claude API's on-demand compaction beta, enabled by the header `compact-2026-09-04`.